Sales staff keep asking their systems administrator why Claude stops for approval before some actions in a connected service and cannot perform others at all. She wants the owner's limits listed action by action.

List Connectors in the Claude API (`GET /v1/organizations/connectors`) returns them for each Connector, a remote MCP server the organization has added. Its `tool_policies` field is an array of objects, each holding a `tool_name` and a `max_permission`:

```json
{"max_permission": "allow", "tool_name": "tool_name"}
```

`max_permission` is the most a member may choose for the tool: `allow` (Claude calls it without asking), `ask` (the member approves each call) or `blocked` (the tool cannot be used). A `tool_name` of `*` is the connector-wide default and comes first. A tool without an entry is unrestricted.

Requests need `anthropic-beta: ce-connectors-2026-09-16`. The beta covers Claude Enterprise organizations only, not Claude Platform (Claude Console) organizations or those with HIPAA readiness enabled.